# Reference card: which browser use members take which target

In the browser use tool (`browser_toolset_20260801`), Claude calls member tools that your application executes in its own browser. Members that act on a location say where through a `target` object.

**Shapes**

- `CoordinateTarget`: `"type": "coordinate"` plus integers `x` and `y`, measured in viewport pixels.
- `RefTarget`: `"type": "ref"` plus `ref`, an element reference such as `"ref_5"`.

**Acceptance**

| Members | Coordinate | Ref |
| --- | --- | --- |
| `left_click`, `right_click`, `middle_click`, `double_click`, `triple_click`, `hover` | Yes | Yes |
| `left_click_drag` (both `from` and `target`), `left_mouse_down`, `left_mouse_up`, `mouse_move`, `scroll` | Yes | No |
| `scroll_to`, `form_input`, `file_upload` | No | Yes |

A drag therefore carries two coordinate objects:

```json
{
  "from": { "type": "coordinate", "x": 120, "y": 340 },
  "target": { "type": "coordinate", "x": 480, "y": 340 }
}
```

**Where references originate.** The output of `read_page` and `find` tags each element, as in `link "Pricing" [ref_5]`. Your executor invents those tags, remembers the node behind each one (by accessibility-node ID, stored selector or an equivalent), and acts on that node when the tag returns. A tag comes back either inside a `RefTarget` or as the plain `ref` parameter of `read_page`, which reads the subtree under that element.

**When a member accepts both.** References are the better choice if the page has a usable accessibility tree. A banner that loads late and pushes a button downward spoils a pixel position, while the reference still points at the button. References also reach controls that are awkward to hit with a pointer. On supported models such as `claude-haiku-5-5`, Claude uses both styles and switches according to what the page exposes. Your prompt and the content your executor returns influence that choice.

`file_upload` is an optional member; leave it disabled unless you need it.